Four Claude Managed Agents API features appear together in one sample app: a `multiagent` coordinator passing its draft to a reviewer agent on a shared event stream, a model override for a single session via `agent_with_overrides`, vault credentials placed in a header or JSON body according to `injection_location`, and `event_deltas` token streaming relayed by a thin SSE proxy. The app is a Next.js chat for national park road trips that sits directly on a session and uses neither a chat framework nor a database. It is the `roadtrip-planner/` quickstart.